Enterprise Frontier Safeguards (EFS) for customer traffic (beta) has a route in which customers apply directly to Anthropic. It applies only if Anthropic has told the company serving Claude that its customers apply this way. On that route the company doesn't check its customers' eligibility and doesn't mark their user profiles, the API records that identify each customer's requests. Each customer holds their own bucket for safety data and their own key.